The `expiry` key under `inference.credentials.exchange` chooses how a self-hosted Claude Managed Agents server works out the lifetime of a model gateway token that it received from an OAuth exchange (`inference.credentials.supplier: oauth_exchange`). The default value, `expires_in`, looks at two things despite its name: the response's `expires_in` and the token's `exp` claim, and whichever is earlier counts. The value `jwt_exp` leaves only the `exp` claim in play.

```yaml
inference:
  credentials:
    exchange:
      expiry: jwt_exp
```